Two situations can make the browser reject a Zoom Video SDK web app's call to its signature endpoint with a CORS (cross-origin) error. One is a protocol mismatch, where the frontend runs on HTTPS and the backend answers on HTTP. The other is that the backend sits on a different origin from the page. This diagnosis comes from the Zoom plugin's Video SDK web reference, in Anthropic's `knowledge-work-plugins` repository.